A newsroom's Slack admin installed the Claude app for Claude Tag on Monday. On Tuesday, an editor wants a recap of a month of discussion in the elections channel and notices that Claude isn't in the member list. She had assumed the install put it everywhere.

Installing the Claude app adds it to no channel. Claude reads and posts only in channels it has been added to and in direct messages, and reading a channel's full history requires being added there. The editor can run `/invite @Claude` in the elections channel to bring it in.

One distinction matters to the admin: workspace search can surface content from public channels, the same as for any app with the search scope. A search result from a channel therefore doesn't mean Claude is a member of it.